Two partners in a bike shop keep their accounts in Xero, sell in the store through Square and online through Shopify, and pay with a bank card that is not linked to anything. They wonder whether that setup is enough to have Claude wrap up their month. For the close-month skill in Anthropic's small-business plugin, the one requirement is a ledger, meaning the accounting system that holds the books: MYOB, NetSuite, QuickBooks, Xero, or Zoho Books. The five are treated as peers, so Xero qualifies as well as any other. Gusto, PayPal, Ramp, Shopify, Square, and Stripe are optional and are used when connected, which brings in the shop's Square and Shopify data. For sources without a connection, such as the unlinked card, the skill falls back to statement or CSV uploads.